# Claude Code authentication: questions about the credential in use

**I pay for a Claude subscription. Why does Claude Code fail to authenticate?**

Check whether `ANTHROPIC_API_KEY` is set in your environment. Once you approve that key, Claude Code prefers it to your subscription, and a key from a disabled or expired organization can cause authentication failures. Run `unset ANTHROPIC_API_KEY` to return to the subscription.

**How can I tell which method is active?**

Run `/status`. When both a login and an API key are configured, it flags the one that is not being used.

**I ran `ant auth login`. Why is my `/login` subscription still used?**

Anthropic profile and federation credentials, the ones used by the `ant` CLI and Workload Identity Federation, generally outrank subscription OAuth from `/login`, which is the default for Claude Pro, Max, Ultra, Team, and Enterprise users. A profile created by `ant auth login` is a special case: it sits below `/login` unless you name it in `ANTHROPIC_PROFILE`.

```bash
export ANTHROPIC_PROFILE=default
```

An API key that `/login` saved still takes priority over the named profile.

**My work machine accepts only the gateway sign-in. What causes that?**

Your machine's managed settings set `forceLoginGatewayUrl` or set `forceLoginMethod` to `"gateway"`. With that policy, a session launched from a terminal or IDE uses only the gateway sign-in, provided no variable such as `CLAUDE_CODE_USE_BEDROCK` or `CLAUDE_CODE_USE_VERTEX` selects a cloud provider. The behavior requires Claude Code v2.1.261 or later, rising to v2.1.265 or later where `forceLoginGatewayUrl` is the only one set.